**`ok session=…` and `nack session=…` log lines (Claude Code 2.1.318)**

`ok session=…`, a log line of the self-hosted runner's orchestrator, prints on stdout at every log level as of Claude Code 2.1.318. Before, it appeared only at debug level, on stderr. It now has `reason=…` after `jti=…`. The `nack session=…` line ends its fields with `reason=…` following `retryable=…`. Scripts that match either of these strings need updating:

```
retryable=true:
retryable=false:
```